**Checking which fallbacks a primary model accepts**

Before sending the `fallbacks` parameter on the Messages API, a developer can confirm which model IDs the primary model will take in `fallbacks[i].model`. The Claude API's beta Models API publishes that set per model. If the set comes back as an empty list, that model cannot serve as the primary in a request using `fallbacks`. The list, which may also be `null`, is the `allowed_fallback_models` field.